**How long to wait and what to say to a silent agent**

Five tool-calling steps with nothing shown to the user are enough to prompt a nudge in Anthropic's Python example for the Claude API, and at most three nudges follow if the silence continues. The wording sent to Claude is: "The user hasn't heard from you in a while: say in a few words what you're doing, then continue." In the code of this beta quiet-agent reminder example, the text is stored in `REMINDER` and the numbers appear as:

```python
QUIET_LIMIT = 5
MAX_REMINDERS = 3
```